**Troubleshooting: missing notifications, timestamps, and indicators in the Claude Code VS Code extension**

New Look is a setting (`claudeCode.newLook`, extension v2.1.333 or later) that swaps the design of the chat panel and the sessions list. Its default differs between installs, so two people may see different behavior. To check a window, type `/` in the prompt box: a **Turn off new look** entry means New Look is on.

**No operating system notification arrives when Claude finishes.** Check three things. `claudeCode.systemNotifications` is `false` by default, so it must be enabled. It needs v2.1.354 or later. It also works only with New Look on. When all three hold, you are notified if Claude finishes or needs your answer while you are in another window.

**New Look was changed, but the panel looks the same.** The setting takes effect after a window reload. Run **Developer: Reload Window** from the Command Palette in every open window. If you checked the box and the design still doesn't change, update VS Code and the extension, then reload once more.

**Message times seem to have vanished.** Hover over a message. With New Look on, most timestamps appear that way. If none show at all, confirm that `claudeCode.showMessageTimestamps` is `true`, its default, and that the extension is v2.1.284 or later.

**The context indicator isn't visible.** Usage may not have passed the threshold yet. On v2.1.330 or later, `claudeCode.contextUsageThreshold` sets the percentage of context usage that must be exceeded before the indicator shows, and it starts at `50`. Lower the number to see the indicator sooner.